During code review, Hannah pauses at a teammate's change to their Model Context Protocol (MCP) email tool. The reply form now opens with recipients already typed in, and she asks whether this opens a new risk or alters what the tool may ask people for.

The change uses default values in elicitation, the MCP mechanism that lets tools request information on demand. SEP-1034 (created 2025-07-22, status Final) states that defaults bring no new security concerns. Clients retain full control over what data is sent to servers, and users see default values and can modify them before submission.

One rule carries over untouched: the existing guidance against requesting sensitive information still applies. Hannah can approve a `default` on the `recipients` field, and she should still reject any field that asks for sensitive information, pre-filled or not. The current MCP specification supersedes SEP-1034 for authoritative requirements.